Session, token, and estimated-cost counts for each Claude Desktop user, conversation, and model aren't reported to Anthropic by default in an Enterprise Admin Console deployment. These usage analytics exclude prompt, response, and file content. Counts already received stay with Anthropic after reporting is turned off; an administrator can delete them, and Anthropic retains a record of that deletion request. Reporting happens only while an administrator has turned on **Report desktop usage to this organization** on the **Telemetry & updates** page.